**Should I auto-restart on-demand runners too?**

*I'm setting up a Claude Code self-hosted environment and put a restart policy on every runner we have. A few of them are on-demand runners. Same policy for those?*

No, leave the on-demand runners out of it. In a Claude Code self-hosted environment (public beta on Team and Enterprise plans), runners are the processes you deploy inside your network to run cloud sessions. An on-demand runner has a work order that is single-use, so don't restart it after it exits.

The usual advice to have a supervisor restart a runner whenever it exits applies to your other runners. Scope the restart policy to those and exclude the on-demand ones.